Agents in Claude Managed Agents (beta) are versioned, and a Java session request can specify a version along with the agent ID. The short form `.agent(agent.id())` passes the ID alone. To send both values, build a `BetaManagedAgentsAgentParams` object and give that to `.agent(...)`. Import it from `com.anthropic.models.beta.sessions`; looking in `com.anthropic.models.beta.agents` is the wrong place.

```java
import com.anthropic.models.beta.sessions.BetaManagedAgentsAgentParams;
import com.anthropic.models.beta.sessions.SessionCreateParams;

var session = client.beta().sessions().create(SessionCreateParams.builder()
    .agent(BetaManagedAgentsAgentParams.builder()
        .id(agent.id())
        .version(agent.version())
        .build())
    .environmentId(environment.id())
    .build());
```